40-60% fewer tokens than the English equivalent: that is the saving one company reported for complex application requirements written in dense languages such as Japanese. Its CEO, Christel Buchanan, attributed the gap to information density and said a 200-token English description might need only 80-100 tokens in Japanese. The finding is ChatAndBuild's own, as recounted in Anthropic's case study on its use of Claude.